A member's automatically raised spend limit may still show the higher amount after its expiry time has passed. This is expected in the Claude API's `GET /v1/organizations/spend_limits/effective` response for Claude Enterprise organizations (Claude Console organizations are unsupported). The raise expires when the limit's next period starts, but Anthropic performs the revert some time afterward. The RFC 3339 datetime recording that expiry in List Effective Spend Limits is `expires_at`, inside `auto_raise`.